Sending a deposition outline outside the privilege circle can waive its protection, which the outline inherits from the case materials and work product it was built from. For that reason, distribution to co-counsel, the client or experts should be a deliberate decision, and the file should be marked appropriately and stored in the privileged-materials folder. These instructions form the privilege notice in the outline template of `/deposition-prep`, a skill in Anthropic's litigation-legal plugin (claude-for-legal repository).